**Add folder: setting the working folder for an outside counsel review**

Add folder, in the Claude desktop app, selects the working folder for an outside counsel review in Claude Cowork. Before choosing it, the user puts two things in one folder on their machine: the outside counsel billing guidelines and the matter budget tracker. Once that folder is selected, Claude reads from it and writes its results back to the same place, namely the variance table of matters against budget and the talking points for the partner conversation.